A freight-contract reviewer still sends the header `server-side-fallback-2026-06-01`. When the team adds a backup model that doesn't support the request's task budget, calls return a 400 error.

That is how this version of the Claude API's server-side fallback beta treats an unsupported `thinking`, effort, or task budget on a fallback model. The remedy is to set the whole field on that model's `fallbacks` entry, which here means a complete `output_config` that the backup supports.

Setting the whole field matters because, under the June beta, an entry's `output_config` replaces the request's entire object. Anything the team wants kept has to be restated. Writing `null` doesn't clear the setting, since this beta counts `null` on an entry as not set.

With `server-side-fallback-2026-07-01`, unsupported values fall to the model's default and `output_config` combines field by field.